With a list of internal URLs on screen, a print shop's developer must decide which ones get a tunnel address. The shop's job-queue MCP server uses an MCP tunnel in Claude Enterprise, and its private authorization server has a route named `auth`.

In split metadata, the caller decides the hostname. Claude calls go to the route's tunnel hostname, which covers `issuer`, the token and registration endpoints, and any revocation or userinfo endpoint. Members' browsers load `authorization_endpoint`, and a tunnel hostname accepts connections only from Claude, so that entry needs a host that browsers can reach:

```json
{
  "issuer": "https://auth.abc123.tunnel.anthropic.com",
  "authorization_endpoint": "https://sso.example.corp/authorize",
  "token_endpoint": "https://auth.abc123.tunnel.anthropic.com/oauth/token",
  "registration_endpoint": "https://auth.abc123.tunnel.anthropic.com/oauth/register",
  "code_challenge_methods_supported": ["S256"]
}
```

Once this is published, clients on the shop's own network, such as Claude Code on a member's computer, can't sign in.